If a session in the Claude Managed Agents beta is given the repository `https://github.com/owner/repo` with no location specified, the code is mounted at `/workspace/repo`, following the default pattern `/workspace/<repo-name>`. The optional `mount_path` field chooses a different place. A branch is selected with `"checkout": {"type": "branch", "name": "main"}`, and a commit with the shape `{type: "commit", sha: "..."}`. The repository address in `url` is not enough by itself, since a token of the form `ghp_...` must accompany it in `authorization_token`. All of these fields belong to a session resource of type `github_repository`.